**Q: I never chose an API version in my PHP app. What decides which one my Claude requests use, and how would I get a newer one?**

The major version of your SDK decides it. Every request to the Claude API uses an API version. With the Anthropic PHP SDK, your requests use the API version that was current when your installed major version of the SDK was released.

To move to a new API version, upgrade the `anthropic-ai/sdk` package to a new major version. Updates that stay within the same major version keep the same API version, because the choice is tied to that major version's release. For example, version 1.0.0 of the PHP SDK is the first to use API version `2026-10-21`.